A platform engineer named Priya is building a report of temporary spending increases at her Claude Enterprise organization, with a column for each person's previous cap. For some members she cannot find a number to put there and suspects she is missing a field.

Nothing is missing. In the Anthropic Terraform provider (public beta), the `anthropic_beta_spend_limit` resource describes the undoing of an automatic raise in `auto_raise.reverts_to`, which has two variants. The nested schema for `auto_raise.reverts_to.inherited` lists no attributes of its own. That variant means the revert removes this limit so an inherited one applies again. The `amount` variant differs: it carries a nested `amount` string with the member's earlier per-user limit, in the minor unit of the limit's `currency`.

Priya fills her column from `auto_raise.reverts_to.amount.amount` where that variant applies, and labels the other rows as falling back to an inherited limit.